**For a Slack digest of Claude Tag Bundle changes, I'd like to print "removed repo X". Will the name always be in the event?**

No. In the `github_access_changes` items of the Activity Feed event `ccr_agent_proxy_profile_updated`, removed repositories appear only by GitHub ID in two cases:

- The change used the API, and your organization stores data outside the US.
- Your organization uses, might use, or couldn't be checked for a customer-managed encryption key.

A name that is present can also be out of date. Match repositories on the IDs, such as `repo_ids_removed` and `repo_ids_added`, and treat names as labels only. The Claude Tag API is a beta that's limited to Claude Enterprise organizations.